**Workshop outline: "available" and "eligible" are different questions for Claude's web fetch tool**

Learners often merge two lookups. This session on web fetch, the tool with which Claude retrieves webpages and PDF documents, keeps them apart.

**Part 1. Availability: can the tool be called?** Contrast two platforms.

- On Claude Models on Google Cloud (Anthropic managed), the answer is yes for all models, through the Messages API and through Managed Agents.
- On a Microsoft Foundry deployment hosted on Azure, the answer is yes for all models through the Messages API, as long as the tool type is `web_fetch_20250910`. Stress that the condition is on the version string and places no limit on the choice of model.

**Part 2. Eligibility: which data handling statuses apply?** For `/v1/messages` requests with the `web_fetch` tool, there are two statuses and they point in opposite directions.

- Zero data retention (ZDR): eligible. Restrictions apply to Covered Models, and `web_fetch_20260209` and later versions are not eligible for Legacy ZDR or EFS ZDR by default, because they use dynamic filtering (Claude running code to filter fetched content).
- HIPAA: not eligible.

**Part 3. Destinations: who ends up holding what?** The caller receives the fetched web content in the API response. The publisher of the fetched site might keep request data, for example the URL and request metadata, under policies that the publisher sets.

**Closing check.** Ask: "The tool is ZDR eligible, so does a fetch leave nothing with anyone else?" The expected answer is no. A website publisher is a third party and might retain request data under its own policies even though the tool is ZDR eligible.